**Q: Can I ask Claude to launch a subagent on an exact version like `claude-opus-5-5` just for one run? And will that choice stick if the subagent gets resumed later?**

In Claude Code, Claude can pass a per-invocation `model` parameter when it starts a subagent. On an Agent tool call, though, that parameter accepts only a model alias, such as `opus` or `haiku`. A full model ID like `claude-opus-5-5` isn't accepted there, and neither is `inherit`. For an exact version, put the full ID in the `model` field of the subagent's definition.

As for sticking: once Claude has passed an alias, the subagent holds on to it when it resumes or when it gets a follow-up message.